**Handling an unrecognized MCP log level**

When a client of a Model Context Protocol (MCP) server asks for a log level outside the eight recognized severities, the recommended response (a SHOULD) is to reject that request. The bad value arrives in `io.modelcontextprotocol/logLevel` inside the request's `_meta`, and the rejection is the JSON-RPC error Invalid params, code `-32602`. A fault on the server's own side is reported differently, as Internal error with code `-32603`. This handling is part of Logging, deprecated as of protocol version `2026-07-28`.